**`type` field of `DeletedSkillVersion` (Claude API)**

`type` is the field of the `DeletedSkillVersion` object that states the deleted object type. The Claude API returns this object from the Delete Skill Version endpoint, `DELETE /v1/skills/{skill_id}/versions/{version}`. For Skill Versions the field never varies: its value is always `"skill_version_deleted"`, which is also its default.

```json
{
  "id": "id",
  "skill_version_id": "skill_version_id",
  "type": "skill_version_deleted"
}
```